**Refusals in the Claude API: what they look like and how to read them**

A refusal is the Claude API's way of reporting that a model declined a request. It does not travel through the error path. The HTTP status is 200, and the signal is a `stop_reason` of `refusal`. If the model declines before producing any output, the `content` array is empty, which is why an application can receive a blank result without any exception being raised. The safe order of operations is to inspect `stop_reason` first and read `content` second.

Many refusals carry a category, a label for the kind of request that was declined, in `stop_details.category`. Not all of them do. When a refusal matches none of the named categories, `category` and `explanation` are both `null`, and sending the request again leaves them `null`. An application therefore cannot depend on those two fields to detect a refusal or to supply text for the user. It should branch on `stop_reason` and display wording of its own.

The same logic extends to batch processing. A request that was refused inside a batch is reported with the result type `succeeded`, so a batch can finish with zero errors and still contain items that have no answer. Checking `stop_reason` on every succeeded result identifies the refused items, which can then be gathered and sent again.

Recording refusals makes patterns visible over time. For each one, log `stop_details.category` together with `model`, which shows which prompts and which models are producing them. The category field is spelled differently across SDK languages: Java and PHP use `stopDetails.category`, while C# and Go use `StopDetails.Category`.